**Why a bootstrap-delivered Vertex setting waits for the user**

A Claude Desktop on 3P setting can come from an MDM profile, the local configuration file or the Enterprise Admin Console without any user approval. Delivery by a bootstrap server works differently for certain keys: the value stays inactive until the user approves it, unless machine-scoped device management set that server's address. Administrators override that default with `trustBootstrapDelivery`. For Google Cloud's Agent Platform (formerly Vertex AI), keys that behave this way include `inferenceVertexWorkforceOidc`, `inferenceVertexWorkforceAudience`, `inferenceVertexWorkforceUserProject`, `inferenceVertexOAuthClientId` and `inferenceVertexBaseUrl`, all marked "consent required".